`statsig.anthropic.com`, `*.sentry.io`, `claude.ai` and `platform.claude.com` don't need allowlisting for runner or session traffic in a Claude Code self-hosted environment. They show up in some older enterprise network checklists, but the runner doesn't reach them. Its feature-flag fetches go to `api.anthropic.com`, and it authenticates with the environment secret, the credential that registers runners, rather than with interactive OAuth. Self-hosted environments are in public beta on Team and Enterprise plans.